A request that uploads a Plugin version can go without a beta header, provided that it carries a version header such as this one:

```
anthropic-version: 2026-10-21
```

The beta header in question is `anthropic-beta: ce-plugins-2026-09-01`, which may be sent but need not be. The rule holds for `POST /v1/organizations/plugins/{plugin_id}/versions`, the Create Plugin Version endpoint of the Claude Plugins API, which is open to Claude Enterprise organizations only.